A developer at an advisory firm is studying how one Claude workflow can gather records from several systems and still finish in one turn. The estate-and-tax-brief skill in Anthropic's Claude for Financial Advisors plugin shows one design. It tells Claude to dispatch the data reads of Steps 1 through 4 as `claude-for-financial-advisors:source-extract` subagents, helper agents that each query one system, all in a single message. Each read is one `Agent(claude-for-financial-advisors:source-extract)` call, run in the foreground with `run_in_background: false`, so that every block comes back as its call's result inside the turn. There is one read for the CRM, one for the estate plan and one for the tax look-back, both from Wealth.com, and one for each connected custodian, portfolio or alternatives platform. The reads can run together because they share no state.